**Code review: a launcher script for Claude Code agent view**

The script under review starts a background session and opens agent view, the research-preview screen in Claude Code that lists background sessions.

```bash
claude --bg -p "$TASK"
claude agents --model "$MODEL" --effort "$EFFORT" \
  --plugin-dir "$PLUGINS" --dangerously-skip-permissions
```

**Line 1, blocking.** `--bg` can't be paired with `-p` or its long form `--print`. Claude Code v2.1.198 began rejecting the pair with an error, so drop `-p`. That release also made `/login` work in agent view, where it opens the sign-in dialog.

**Line 2, fine.** `claude agents` accepted `--model` and `--effort` from v2.1.142. That version also added `--permission-mode`, `--dangerously-skip-permissions`, `--settings`, `--add-dir`, `--plugin-dir`, `--mcp-config`, and `--strict-mcp-config`. Please state the minimum version in a comment.

**Line 3, `--plugin-dir`.** Keep it after `agents`, as written. From v2.1.200, a flag in that position affected two things: the dispatched sessions, and agent view's own autocomplete for subagents and skills in the dispatch input where tasks are typed. Anyone relying on the autocomplete needs v2.1.200 or later.

**Line 3, `--dangerously-skip-permissions`.** The result depends on the version. Before v2.1.196 the flag was silently dropped when passed to `claude agents`. Version 2.1.196 made it display the bypass disclaimer, so users of this script should expect to see that. Confirm that this flag is the one you mean, because `claude agents` also accepts `--allow-dangerously-skip-permissions`, which arrived in v2.1.143 together with the `worktree.bgIsolation` setting.